**From two definition files to a working agent and sandbox**

Two files define the resources behind the assistant-ui Claude Managed Agents quickstart. `environments/spreadsheet-analyst.yaml` describes a cloud sandbox with open networking and pandas preinstalled. `agents/spreadsheet-analyst.md` puts the system prompt in its prose and the model and tools in its frontmatter, including `always_ask` bash and the custom `show_chart`. The app finds the created resources through IDs in `claude-lock.json`. A plan is displayed first, and both resources are created after approval. The command that does this is `ant apply`, from version 2.0 or later of the `ant` CLI:

```bash
brew install anthropics/tap/ant
ant apply agents environments
```